How small must a café menu photo be before Claude leaves its size alone? The builder of a menu-digitizing service guessed "long side at 1,568 pixels" and got misplaced price boxes. Anthropic's reference Python helper, `resized_size`, computes the exact pre-padding size, and its test has three conditions:

```python
def fits(w, h):
    return (
        math.ceil(w / 28) * 28 <= max_edge
        and math.ceil(h / 28) * 28 <= max_edge
        and math.ceil(w / 28) * math.ceil(h / 28) <= max_tokens
    )
```

The first two check each side, rounded up to a multiple of 28, against the edge limit. The third counts visual tokens, one per 28×28 pixel patch. An image that already passes comes back unchanged. Otherwise the helper binary-searches along the long edge for the largest aspect-preserving size that passes. With standard-tier limits (`max_edge=1568`, `max_tokens=1568`), 1920×1080 becomes 1456×819, not 1568×882. High-resolution-tier models use 2576 and 4784.